Customer-managed encryption keys (CMEK) for Claude Enterprise apply going forward from the moment a key is connected. CMEK lets an eligible organization encrypt certain new Claude data at rest with a key in its own cloud account, and the organization's Owner or Primary Owner connects that key after Anthropic enables the feature. Only content stored after the connection is encrypted with the key. A file stored before the connection, for example, is not encrypted with it.